An event producer keeps a conference agenda in a spreadsheet and wants a script that adds new talks, fixes their details and removes cancelled ones in Zoom Events. In the Zoom Events API these agenda items are sessions. The partner-built Zoom plugin for Claude shows Sessions as the largest tag, with 15 operations, five of which cover this job:

```
GET    /zoom_events/events/{eventId}/sessions              getEventSessionList
POST   /zoom_events/events/{eventId}/sessions              createEventSession
GET    /zoom_events/events/{eventId}/sessions/{sessionId}  getEventSessionInfo
PATCH  /zoom_events/events/{eventId}/sessions/{sessionId}  updateEventSession
DELETE /zoom_events/events/{eventId}/sessions/{sessionId}  deleteEventSession
```

The script lists or creates sessions on the collection path, which needs only the event ID. To read, change or delete one talk, it adds the session ID and uses GET, PATCH or DELETE respectively.